The Claude Cowork built-in browser, part of the Claude Desktop app, behaves differently under HIPAA on Team and Enterprise plans. In organizations that have enabled HIPAA, it stays off until an Owner turns it on in Organization settings > Capabilities. With the HIPAA configuration applied to Claude Code (local mode) and Cowork (local mode), the built-in browser isn't available, and no setting turns it on.